**A one-approval merge despite a two-approval company rule**

Tomás, an engineering manager at a game studio, noticed that a pull request in the tools repository merged with one approval, although the studio-wide rule asks for two. The tools team had written a rule of their own for those files.

This is how Claude Approvals treats an organization rule that doesn't set `nested`, because the default is `overwrite`. When a repository's own rule has a `verdict` (what a change needs, such as how many people approve) and applies to a file, Approvals uses that rule in place of the organization's rule. It makes no difference whether the repository's rule is stricter or looser.

```yaml
# in claude-config; nested defaults to overwrite
  - purpose: "By default, a change takes two people."
    paths: ["org:**"]
    verdict: { claude: comments, seats: 2 }
```

To keep both rules in force, Tomás would add `nested: inherit`.